**Q: Do the lower and upper groups get their own learning objectives in a math plan from the `k12-lesson-differentiation` skill? I assumed each tier had a separate goal.**

They do not. The skill's math reference in anthropics/k12-teacher-skills keeps one learning objective across all tiers, preserved from the teacher's original lesson.

The approach is summarized in the Differentiation Overview, a single paragraph of at most 3 sentences. It names the prerequisite standard and the forward standard by code plus a short gist, never full text, since the target standard already appears verbatim in the header. A state standard from the Learning Commons Knowledge Graph is preferred when the state is known and the graph has it. Otherwise the plan uses a CCSS (Common Core) proxy referenced in a footnote, or a concept-level fallback.